Silent message-thread failures on the Claude API show up in request bytes. A working thread sends only new messages after a conversation's first call, so a large request later on marks a full resend or a dropped thread. Count those large requests and keep the count beside every timing. Before timing anything, check the bytes of a second request to confirm that the API accepted `thread`.